A gateway can sit between a commerce agent and the model only if it serves `/v1/messages` and supports streaming. Teams on a cloud platform look up the client class and model ids in `docs/deployment.md` of the anthropics/commerce-agents repository. Anyone who leaves the choice unstated gets the Anthropic API. These three routes are what the commerce-builder plugin's `/scaffold-commerce-agent` command offers when it interviews a user about model access.